**`CompletableFuture` cancellation reaches the HTTP layer**

A `CompletableFuture` from an asynchronous Anthropic Java SDK call is tied to the request behind it. Canceling that future has two further effects: the HTTP request to the Claude API is aborted, and any retries of the call stop. The condition is the Java version. These effects apply on Java 9 or later, while the SDK as a whole supports Java 8 and up, so an application on Java 8 should not count on them.